**Q: I administer Claude Code for my company. My understanding is that a plugin someone installs on their own machine can still reach our permission rules and managed settings. Is that so?**

Not while the `sec-default` mod is seated. A mod is a Claude Code plugin whose behaviour lives in a hooks module, and `sec-default` is one of seven that ship inside Claude Code. It keeps six things that belong to an organization out of reach of the plugins a person installs: classic hooks, prompt content, managed settings, tool policy, permission rules and the pinned environment. It also keeps those installed plugins from running the model's call before that call is allowed. The mod is seated only under certain conditions, such as a machine with managed settings or a Team or Enterprise organization.